Maintaining project context across several agent sessions is possible for Claude on Microsoft Foundry, with no narrower model list than Anthropic's own Claude API has. Both platforms cover all models and both deliver the capability through the Messages API. Claude does it by writing files that the application stores and by reading them again in a later conversation. This file-based feature is called the memory tool.